**Booking the owner's time for a swap**

Only the founder of a furniture marketplace holds the primary owner role in its Claude Enterprise organization, and the developer must tell her exactly which screens to open when they change the member-management script's secret. He assumes that making a key and removing one happen in different places.

For an Enterprise Admin API key that serves a single organization, one page does both. It is the API settings page in claude.ai, found as **API** under **Organization settings**, at https://claude.ai/admin-settings/api-access.

On the first visit, she goes to the **Keys** section, clicks **Create key**, names the key, selects its scopes and stores the secret, which is displayed in full only once. The developer then moves the script to the new key and confirms that its calls succeed. On the second visit, she deletes the old key on the same page.